**`kubectl rollout restart` during an MCP tunnel CA replacement on Helm**

`rollout restart` on the tunnel's deployment is how a Helm install of a Claude Enterprise MCP tunnel stops serving an old server certificate that you supplied, after a certificate from the new certificate authority (CA) is deployed. Run the first command in each cluster:

```bash
kubectl -n mcp-tunnel rollout restart deployment/mcp-tunnel
kubectl -n mcp-tunnel get pods -l app.kubernetes.io/component=gateway
```

The step is finished when the rollout has ended and the second command lists no old pod. The commands assume the name `mcp-tunnel`.